**A huge log file that Claude can't take in one request**

Picture a developer who stores a very large plain text log with the Files API and then points to its `file_id` in a `/v1/messages` call. Storage allowed it because files may be up to 500 MB each. The Messages call is still refused if the file is larger than the context window. The failure has status 400 and is the Files API error called "Exceeds context window size".